The maintainer of an open-source library is moving a nightly job to GitHub Actions. He needs to know whether he can still choose a model, pass variables, restrict tools and control commit attribution there.

He can do all of it through the `settings` input of the Claude Code Base Action (`anthropics/claude-code-base-action`), the action that runs Claude Code in a workflow. According to its README, that input supports all Claude Code settings options. The README names five of them and says that there are more:

- `model` overrides the default model.
- `env` sets environment variables for the session.
- `permissions` controls tool usage permissions.
- `hooks` defines hooks that run before or after tool execution.
- `includeCoAuthoredBy` includes co-authored-by in git commits.

The maintainer puts these keys in one JSON object and supplies it either inline or as a path to a settings file.